**Is `forceRemoteSettingsRefresh` in the claude.ai admin console enough for self-hosted runners?**

*I already turned on `forceRemoteSettingsRefresh` in the admin console. Do I really have to repeat it in the runner image?*

You do. A new session in a Claude Code self-hosted environment (public beta on Team and Enterprise plans) has no cached copy of your server-managed settings. A key that lives only in the claude.ai admin console is therefore unknown to the session at startup. Should the fetch fail, the session runs without those settings until a later fetch succeeds.

Put the key in the runner image's `managed-settings.json` as well:

```json
{
  "forceRemoteSettingsRefresh": true
}
```

The exception is runners in an environment that receives Claude Tag channels: omit the key there, or those channel sessions fail to start.